An analyst at a manufacturing firm uses the Claude API to judge whether a sensor log points to a bearing failure. She needs only a verdict and a part number, yet waits through four paragraphs of explanation each time.

Output is usually where the time goes, according to the Claude Cookbook on latency optimization, so the first move is to ask for less of it. A shorter answer often means shorter thinking too, which saves more time on easy tasks.

Her task is not easy, though: it needs deep reasoning but only a brief answer. For that case, use structured outputs to keep the reply to the verdict and part number, and set effort separately so the model still reasons as much as the diagnosis requires. Rerunning her eval after the change shows whether accuracy still meets her quality bar.